**Q: We use Claude Platform on AWS. I assumed I'd just send an Anthropic API key as a bearer token to retrieve a skill version. Is the request the same there?**

It's different. On Claude Platform on AWS, the beta Get Skill Version request goes to a regional AWS host, is signed with AWS Signature Version 4 (SigV4) using your AWS credentials, and names a workspace in a header:

```bash
curl https://aws-external-anthropic.$AWS_REGION.api.aws/v1/skills/$SKILL_ID/versions/$VERSION \
    -H 'anthropic-version: 2026-10-21' \
    --aws-sigv4 "aws:amz:$AWS_REGION:aws-external-anthropic" \
    --user "$AWS_ACCESS_KEY_ID:$AWS_SECRET_ACCESS_KEY" \
    -H "x-amz-security-token: $AWS_SESSION_TOKEN" \
    -H "anthropic-workspace-id: $ANTHROPIC_AWS_WORKSPACE_ID"
```

The region appears twice, in the hostname and in the `--aws-sigv4` value. The access key and secret go in `--user`, the session token in `x-amz-security-token`, and the workspace ID in `anthropic-workspace-id`.